**Questions and answers about the Digits plugin for Claude**

*What is the plugin for?*
The Digits plugin is meant for tracking and analyzing finances. In the words of its marketplace listing, it lets you "Turn your Digits financials into a live data feed for Claude."

*Where is it listed?*
Its page in the Claude plugin marketplace is claude.com/marketplace/plugins/digits. The page carries an "Add to Claude" link, which opens in a new tab.

*What can a user ask Claude about?*
The listing names three subjects on which it says users get instant answers. These are transactions, balances and financial statements.

*How many tools does the plugin list, and what are they called?*
A tool is a named operation that a plugin makes available to Claude. Digits lists four of them, in this order:

```
list_businesses
select_business
list_business_users
query_transactions
```

*Is there a pattern in the tool names?*
Three of the four names refer to businesses: `list_businesses`, `select_business` and `list_business_users`. The fourth, `query_transactions`, refers to transactions, which are also the first of the three subjects that the listing says Claude can answer questions about. Two of the names begin with `list`, one begins with `select` and one begins with `query`.